Rafael ships a desktop app whose build step packs all of its code and dependencies into one bundle. He is adding Claude through the TypeScript Agent SDK and has written `import { query } from "@anthropic-ai/claude-agent-sdk"`, as he would in a small script.

For an application that bundles the Agent SDK together with its own dependencies, the better import is the `/core` entry, a second entry point of the same package:

```typescript
import { query } from "@anthropic-ai/claude-agent-sdk/core";
```

The root entry inlines copies of `zod` and `@modelcontextprotocol/sdk`, whereas `/core` imports them from `node_modules`, so a bundle that already has them doesn't gain duplicates.

Rafael checks two versions before he switches. The `/core` entry requires TypeScript Agent SDK v0.3.282 or later, and its types require TypeScript 5.0 or later. He also changes every import in the process, since the root and `/core` entries shouldn't be loaded together.